`allowWrite` and `denyWrite` in Anthropic Sandbox Runtime (srt) take literal paths on Linux. Glob support there is narrower than on macOS because bubblewrap, the Linux sandboxing primitive srt uses, binds concrete paths. A trailing `/**` is dropped, so `src/**` means `src`. Any other glob pattern in these two lists is skipped, unless the entry is also the name of a path that exists, in which case that path is what gets applied.